# The Meeting SDK Android Preflight Runbook in the Zoom Plugin

The GitHub repository anthropics/knowledge-work-plugins includes a partner-built Zoom plugin for Claude, which helps plan, build and debug Zoom integrations. Inside its `skills/meeting-sdk/android` folder is `RUNBOOK.md`, titled "Meeting SDK Android 5-Minute Preflight Runbook". It is a short series of checks to run on a Zoom Meeting SDK integration for Android before any deep debugging begins.

The runbook is explicit about its own status. The entrypoint of the skill is `SKILL.md`, and the runbook calls itself an operational convention that is recommended, not a file the skill requires. It also carries a caution about names: SDK and API names can drift from one version to another, so a developer should validate the current names against the docs or raw docs before a release.

The first numbered check concerns the integration surface, meaning the way the app reaches Zoom. The developer confirms that the app really embeds the Meeting SDK on Android and does not rely only on the REST `join_url`. Wrapper platforms get a separate note at this stage. Web, React Native and Electron require extra runtime and bridge checks.

The same check sets an order for interface work. The runbook advises choosing the default/full UI first, and moving to a custom UI only once joining or starting a meeting works stably. A team that follows this advice has a working join or start flow in hand before it begins building its own meeting interface.